**Which model and output limit does the Cookbook's finance Skills notebook use?**

*Question:* I'm porting the financial Skills example into our own codebase and want to match its settings exactly. What model ID does it call, and what token cap?

*Answer:* The Claude Cookbook notebook "Claude Skills for financial applications" (October 15, 2025) calls `claude-sonnet-5-5` and sets `max_tokens=4096` for its Skills requests. In its Python code, the model ID is stored once in a constant:

```python
MODEL = "claude-sonnet-5-5"
```

Its helper function, `create_skills_message`, then passes `model=MODEL` and `max_tokens=4096` to `client.beta.messages.create` in the Anthropic Python SDK. The call is a beta request, and it also carries the Skills in `container`, the code execution tool in `tools`, and the betas `code-execution-2025-08-25`, `files-api-2025-04-14` and `skills-2025-10-02`.